Forty lots into an estate sale, an auction house decides that every remaining catalogue description should give dimensions in centimetres. The cataloguing agent is mid-conversation, and the developer looks for a way to edit its standing instructions without starting again.

Editing is not possible: in Claude Managed Agents (beta), the agent's configured `system` field, its system prompt, is fixed for the lifetime of a session. Appending is possible. Sending a `system.message` event to the session adds system-level guidance mid-session, here a line such as "Give all dimensions in centimetres." The configured `system` text itself stays unchanged.

This event works only on models that support it, so the developer checks support for the session's model before depending on it. A session that needs a wholly different `system` value has to receive it as an agent configuration override when it is created.